A consultant brought in to assess a target's supply chain has been given access to a few folders of a deal's data room. She wonders whether connecting Claude would show her more of the room than she can open when she signs in herself.

According to the Claude marketplace listing for Intralinks DealCentre AI, it would not. The product is an MCP server that gives Claude tools for working with DealCentre AI data rooms, and the listing says every MCP tool call is scoped to only the documents the authenticated user is already permissioned to see in the platform. The reason it gives is that the AI capabilities are embedded natively in DealCentre rather than layered on as a separate integration. By that account, her searches and questions through Claude reach only the documents she already has access to.